# Design note: list calls for an overview screen built on the Anthropic Go SDK

An internal overview screen shows vaults, deployments, deployment runs, the resources of one session and the events of one session thread. All five lists come from beta services in anthropic-sdk-go. Each `List` method returns a `*pagination.PageCursor[T]` and an error, where `T` is the type of the listed item.

**Lists that need no parent ID.** Three calls take only a context and a params struct:

- `client.Beta.Vaults.List` uses `BetaVaultListParams`, calls GET /v1/vaults, and pages `anthropic.BetaManagedAgentsVault`.
- `client.Beta.Deployments.List` uses `BetaDeploymentListParams`, calls GET /v1/deployments, and pages `anthropic.BetaManagedAgentsDeployment`.
- `client.Beta.DeploymentRuns.List` uses `BetaDeploymentRunListParams`, calls GET /v1/deployment_runs, and pages `anthropic.BetaManagedAgentsDeploymentRun`.

Runs have their own service and their own top-level path, so the runs panel does not call `client.Beta.Deployments`. Opening one run uses the service's only other method, `Get(ctx, deploymentRunID, BetaDeploymentRunGetParams)`, at GET /v1/deployment_runs/{deployment_run_id}.

**Lists that need a selection first.** Two calls take an ID before their params:

- `client.Beta.Sessions.Resources.List` takes `sessionID` and `BetaSessionResourceListParams`, calls GET /v1/sessions/{session_id}/resources, and pages `anthropic.BetaManagedAgentsSessionResourceUnion`.
- `client.Beta.Sessions.Threads.Events.List` takes `threadID` and `BetaSessionThreadEventListParams`, calls GET /v1/sessions/{session_id}/threads/{thread_id}/events, and pages `anthropic.BetaManagedAgentsSessionEventUnion`.

**Editing vaults.** The vault panel also creates and edits entries. `New` with `BetaVaultNewParams` is POST /v1/vaults. `Get` with `BetaVaultGetParams` and `Update` with `BetaVaultUpdateParams` both take `vaultID` and send GET and POST to /v1/vaults/{vault_id}. All three return `*anthropic.BetaManagedAgentsVault`, a pointer to the same type that the vault list pages through.